`pending: Future[BetaMessage] | None` is the variable that tracks the in-flight request in Python background compaction (Claude API, beta). A single-worker executor runs the compaction call while the conversation continues. `swap_in` replaces the first `sent` messages with the summary, and `SYSTEM` is the system prompt.

```python
executor = ThreadPoolExecutor(max_workers=1)
pending: Future[BetaMessage] | None = None

sent = len(history)
pending = executor.submit(
    client.beta.messages.create,
    model="claude-opus-5-6",
    max_tokens=16000,
    system=SYSTEM,
    betas=["compact-2026-09-04"],
    messages=history.copy(),
    compaction={"type": "summarize"},
)

# at the top of a later turn
if pending is not None and pending.done():
    swap_in(history, pending.result(), sent)
    pending = None
```